An operator turns a specific feature on and assumes it is running, but a wider option set to off has silently cancelled it. When documentation says the wider switch reaches that far, the combination is treated as known; without such documentation it is reported as a class 2 finding, an inconsistent combination. The Claude Security plugin's Configuration Interaction Audit, stage 3 of its attack-surface-analysis skill, calls this pattern master-switch shadowing.